A reviewer looking over a pet-boarding app's pull request asks what stops the stream listener's open requests if the kennel-availability tool task throws. The code has no answer yet.

With the Claude Managed Agents session tool runner in TypeScript, cleanup uses two separate aborts:

```typescript
const runner = client.beta.sessions.events.toolRunner(session.id, { tools: [checkKennels], maxIdleMs: 0 });
async function runTools() {
  for await (const call of runner) if (call.isError) console.error(`${call.name} failed`);
}
const stop = new AbortController();
try {
  await Promise.all([runTools(), followSession(stop.signal).finally(() => runner.abort())]);
} finally {
  stop.abort();
}
```

`checkKennels` is the app's `betaZodTool` definition, and `followSession` is its own event loop, which passes `stop.signal` to its requests. Calling `stop.abort()` in the `finally` block around `Promise.all` covers those requests whether the work succeeded or threw. The runner has its own method, `runner.abort()`, called when `followSession` ends. For that reason `followSession` must keep reconnecting until the turn is over.